`applyFlagSettings()` in the TypeScript Agent SDK, which changes settings on a running session in streaming input mode, shallow-merges top-level keys across successive calls. Nested objects are not deep-merged. A second call with `{ permissions: {...} }` replaces the whole `permissions` object from the prior call.

```typescript
// q is the Query object returned by query()
await q.applyFlagSettings({ permissions: firstPermissions });
await q.applyFlagSettings({ permissions: secondPermissions });
// secondPermissions has replaced firstPermissions entirely
```